**Read `plugin_ids_incomplete` first**

`plugin_ids_incomplete` should be checked before `plugin_ids_added` and `plugin_ids_removed` on `ccr_agent_proxy_profile_updated`, the Activity Feed event for a Claude Tag Bundle change. A value of `true` warns that plugins might be missing from the lists. Example causes are a list cut at 100 plugins, a removed entry that wasn't a valid plugin ID, and an organization that uses a customer-managed encryption key or couldn't be checked for one. When the field has no value, the event doesn't name the changed plugins. The Claude Tag API is a beta for Claude Enterprise organizations only.